The Intralinks DealCentre AI MCP server, listed on the Claude marketplace to connect Claude with a user's deals on Intralinks' DealCentre AI platform, exposes ten tools. Their names are `ask_deal_ai`, `create_document_request`, `get_all_deals`, `get_data_room_index`, `get_deal`, `get_deal_activity`, `get_deal_contents`, `get_document_insights`, `search_deal_contents` and `submit_question`. Six of the ten names begin with `get_`.